**Looking up a session whose ID you already have**

Suppose an application keeps each user's session ID alongside that user's record and now wants to show details for just that conversation. Listing the whole project with `list_sessions()` and searching the results does more work than necessary. The cheaper route in the Python Claude Agent SDK (v0.1.51+) is a direct lookup with `get_session_info()`, which takes the ID and the project directory.

```python
from claude_agent_sdk import get_session_info

stored_id = "54b0d2d8-2cdc-45f6-9888-8951545c93c2"  # read from your own database
info = get_session_info(stored_id, directory="/path/to/project")
```